**Parsing spreadsheets and PowerPoint files in a Claude Desktop chat**

Spreadsheets, PowerPoint files, and similar formats need parsing, and analyzing attached data inline calls for running code. A Chat conversation in Claude Desktop on third-party (3P) is otherwise limited to attachment formats that Claude understands natively. One feature lifts that limit by allowing code to run against attached files and, when the conversation is inside a project, against files in that project's folders. Its name is advanced file analysis.